Five engineers share one repository for a logistics dashboard. One of them, Kofi, has worked out a good set of project instructions for Claude Code, and his colleagues keep asking him to send the latest version over chat. The copies have already drifted apart.

Those instructions belong in the project-level CLAUDE.md. This is the Markdown memory file that sits in the root directory of the project, is read automatically by Claude Code at the start of each session, and is meant to be shared with the team. It can be committed to version control, and it should be, so that everyone benefits from it. Kofi saves the instructions as `CLAUDE.md` in the repository root and commits the file with the rest of the code, and his teammates get it from the repository.